**Do I pass the system prompt and tools when I start a Claude Managed Agents session?**

*I assumed each session took its own model, prompt and tool list, like a one-off API request.*

No, those settings belong to the agent. In Claude Managed Agents, `model`, `system` and `tools` live on the agent object. The session has a different job: it references an existing agent and provisions the sandbox. In the Python SDK, where these calls are under `client.beta`, the split looks like this:

```python
agent = client.beta.agents.create(
    name="MongoDB Atlas fraud reviewer",
    model=MODEL,
    system=SYSTEM,
    tools=TOOLS,
)
session = client.beta.sessions.create(
    agent={"type": "agent", "id": agent.id, "version": agent.version},
    environment_id=environment.id,
    title="Fraud review",
)
```

`MODEL`, `SYSTEM` and `TOOLS` hold your model choice, system prompt and tool definitions, and `environment` is an environment created beforehand. Notice that the session call repeats none of the agent's three settings.